**Controlling the timing and the manner of tool use in a large MCP host**

A developer whose Model Context Protocol (MCP) host application, for example an agent, spans many servers and tools has two separate decisions to make. One is the moment at which a tool's definition is shown to the model in its context; the pattern that handles this timing is called progressive discovery. The other is the way in which tools get invoked; the pattern for that is called programmatic tool calling. Both are recommended patterns for scaling MCP hosts.